**Q: Total beginner here. What's the quickest way to see an MCP App running before I write any code?**

Connect one of the published example servers to Claude Desktop. An MCP App is interactive UI that an MCP server renders in a Claude conversation, and the examples run locally on your machine.

1. Install Claude Desktop and sign in.
2. Open **Settings > Developer** and click **Edit Config**.
3. Add an example server to `claude_desktop_config.json`, such as Sheet Music:

```json
{
  "mcpServers": {
    "sheet-music": {
      "command": "npx",
      "args": ["-y", "@modelcontextprotocol/server-sheet-music", "--stdio"]
    }
  }
}
```

4. Save the file, then restart the desktop app. The restart connects the server.